**`try` / `finally` around `toolRunner` in the TypeScript SDK**

`toolRunner` goes inside a `try` block when the beta browser and computer toolsets run together in Claude's TypeScript SDK. Results are read with `for await` and `finalMessage()`, and the `finally` block closes both instances. `MyBrowser` and `MyDesktop` are driver classes you supply, as are `client`, `backend`, `display`, `urlPolicy`, and `confirm`.

```typescript
const browser = new MyBrowser(backend, { urlPolicy });
const desktop = new MyDesktop(display, { confirm });
try {
  const runner = client.beta.messages.toolRunner({
    model: "claude-opus-5-6",
    max_tokens: 1024,
    tools: [browser, desktop],
    messages: [
      { role: "user", content: "Copy the heading on example.com into the open text editor." }
    ],
    stream: true,
    runToolsEagerly: true
  });
  for await (const stream of runner) {
    console.log(await stream.finalMessage());
  }
} finally {
  await Promise.all([browser.close(), desktop.close()]);
}
```